# Code review: request filtering and error rewriting in a gateway for Claude Code

The Python below comes from a custom LLM gateway that proxies Claude Code traffic. `KNOWN_KEYS`, `reject` and `respond` are the gateway's own helpers.

```python
user = json.loads(body["metadata"]["user_id"])
if set(user) - KNOWN_KEYS:
    return reject()

if upstream.status == 400:
    return respond(502, "invalid beta flag")
```

**The key filter blocks auto mode checks.** When auto mode's server-side checks don't reach a session, Claude Code adds `"fallback_check":1` to the JSON string in `metadata.user_id` on some of its own classifier requests. Don't reject requests with that key, because after some rejections Claude Code denies the action that the request was checking.

**The filter also trips on `cc_entrypoint`.** Claude Code v2.1.346 or later can add this key on requests through a gateway. It holds the client name from the system prompt attribution block, such as `cli` or `sdk-ts`. Requests succeed without it, and forwarding `metadata.user_id` unchanged passes the name upstream. Don't make it mandatory either: `CLAUDE_CODE_ATTRIBUTION_HEADER=0` removes the key together with the attribution block.

**The rewrite loses a status and a code.** Where the API has stopped accepting `fallback_check` requests from an organization, it answers with a `400` whose `error.details.error_code` is `auto_mode_gateway_check_retired`. Keep the `400`, and keep that string in `error.details.error_code` or in the error message.

**The fixed message hides the rejected value.** Given a `400` with a bare `invalid beta flag`, Claude Code guesses which `anthropic-beta` value failed and retries without it only if the request carried a value it guesses at. Name the value instead, through the API's `Unexpected value(s)` sentence or `capability_rejected: beta_header:` followed by the value.